**What happens if my answer to a workflow thread's tool call turns up after that thread is already gone?**

The response differs by answer type. In Claude Managed Agents (beta), the server archives the threads of a workflow run, the background execution of a multi-agent program that the agent wrote.

- **Tool result:** once the thread is archived, a result for one of its calls has no effect, and it can return 400. On a 400, look up the call's thread in the session's thread list. A status of `terminated` means the result came too late, so drop it.
- **Tool confirmation:** a late one returns 200, and that status doesn't mean the tool ran.

Send each tool result in a request of its own, because the server refuses the whole request when it refuses one event.